Why might a reload happen when plenty of plan credit is left? The trigger considers purchased credits only, so once they reach your threshold, the reload goes ahead no matter how much remains from the Claude Max, Ultra, or Team plan. Spending follows a separate rule: the plan's included credits are used up before purchased ones. Both behaviors apply to a linked Claude Console organization, and the first is how auto-reload works.